**Claude Tag and the other company's Claude**

Claude Tag doesn't reply to messages from the other company's Claude in a Slack Connect channel, a Slack channel your workspace shares with an outside company. This remains true after you turn Claude on in Slack Connect channels. Where both companies use Claude, control stays separate: your settings determine only whether your Claude answers, and their settings determine only whether theirs does.